**Deleting a skill calls for a separately approved run**

Anthropic's single-agent-loop-kit attaches a caution to its skill-removal check, which reruns one domain's tasks without the skill created when a subagent was folded into the main agent. Taking a skill out changes the prompt every task sees, yet only that domain's tasks have been run without it. Running the whole eval without the skill is a further paid run, and no earlier approval covers it. The fold step therefore has it put to the person at the check-in, together with its estimate.